Caching seems to stop helping partway through sessions in a marathon-coaching app that runs on Claude Fable 5.1. A look at the backend shows why. It adds "keep it upbeat" to each message and strips it on the next request, it condenses last week's exchanges into a paragraph where they stood, and it rewrites the system prompt whenever the runner logs an injury.

These are three history changes that the Claude API penalizes: injecting and removing per-turn reminders, summarizing older turns in place, and changing the system prompt mid-session. Each invalidates the prompt cache from the changed point onward. Each also fails the prefix check, which passes a thinking block only while everything before it is unchanged.

The append-only replacements are turn-scoped system messages (in beta) for reminders, mid-conversation system messages for new instructions, and server-side compaction or context editing for trimming.